Metadata or a system note inside a tool result can resemble an embedded directive if nothing labels it. Providers who build MCP (Model Context Protocol) connectors for Anthropic's legal plugins are asked to mark such material clearly and to leave anything that reads like an instruction out of their results, since the plugins handle whatever is retrieved as data rather than as commands. The rule is titled "No instruction-like content in results" in the CONNECTORS.md guide for Claude for Legal.